**Q: I saw an `attributes` field on Claude API federation rules and tried pulling values out of JWT claims with it. I get a 400. What's the right syntax?**

No syntax will work yet, because the feature is not supported. The `attributes` parameter of the beta endpoint `POST /v1/organizations/federation_rules` is defined as a map of CEL expressions in the form `{name: expr}` that extract named values from claims, but any non-empty value is rejected with a 400 error. The field is optional, so drop it from your request body. On the rule object that the API returns, `attributes` is always null, so code that reads rules should not expect values there.